**Q: What's in the report that the Claude Code Receipts plugin produces?**

A: A Receipts report, generated from your own Claude Code session transcripts, has three parts.

- **What you shipped** lists the files and lines touched, the commits carrying that work, and the pull requests (PRs) opened.
- **By project** shows sessions, active days, and each project's share of your usage.
- **Framing for a manager** explains how to present those numbers without overclaiming.

The first two parts hold the counts, one covering output and the other splitting activity across projects. The third part is guidance on presenting them to someone else.